For Claude to help with work that depends on past meetings, it needs a record of those meetings to draw on. Transcripts, notes and enriched context make up that record in the case of Grain, the meeting capture and transcription tool in the Claude marketplace. According to its listing, Grain builds these materials into what it calls an "AI Meeting Data Layer", which Claude then puts to use in the user's work.